Two teammates want to test a tool against different builds of the library beneath it. One has a particular commit in a hosted repository in mind, and the other has a modified copy in a folder on her laptop.

Both cases are handled by `./scripts/link` in anthropics/anthropic-cli, the GitHub repository for the `ant` Claude Platform CLI, which is built on the Anthropic Go SDK. The first teammate links to a specific version from a repository:

```sh
$ ./scripts/link github.com/org/repo@version
```

Here the version can be a branch, a git tag or a commit hash, so his commit hash goes after the `@`. The second teammate passes a path to link to a local copy of the SDK:

```sh
$ ./scripts/link ../path/to/anthropic-go
```